Mei keeps a hand-edited orchestration script in her project folder and has Claude Code start it by its file path. Midway through, she backgrounds the session. When she asks Claude there to pick the job up again, the attempt fails with `nothing to resume`.

Her script is a dynamic workflow, a JavaScript file that coordinates many subagents. Where the file lives matters. If Claude started the run from the path of a script outside `~/.claude/projects/`, such as one in the working directory, Claude can't relaunch that run in a background session.

Whenever a relaunch in the background session ends with `nothing to resume`, the fix is to ask Claude to start the workflow over as a new run. Mei does that in the background session, and the job begins again from the start.